**Q: We have a few thousand people in our org, and I'd love to pull them all from the Claude Compliance API in one go. Can I just ask for 5,000 results?**

A single request can't return that many. On the List organization users endpoint (`GET /v1/compliance/organizations/{org_uuid}/users`), the optional `limit` query parameter sets the maximum number of results, and it accepts values from 1 to 1000. If you leave it out, the default is 500.

To use the largest page size, set `limit=1000`:

```bash
curl "https://api.anthropic.com/v1/compliance/organizations/$ORG_UUID/users?limit=1000" \
    -H 'anthropic-version: 2026-10-21' \
    -H "Authorization: Bearer $ANTHROPIC_COMPLIANCE_API_KEY"
```

For the remaining members, take the `next_page` token from each response and send it as the `page` query parameter in the following request.